**Q: When a command changes directory before deleting something, which folder does Blast Radius look at?**

It measures in the folder the command moves to. Blast Radius, a Claude Code mod that reports what a risky shell command would change before it runs, follows `cd`, `pushd`, `popd` and `git -C` when they appear on the same command line. Otherwise it starts from the session's working folder.

Two cases can't be measured: `cd -`, and a folder that doesn't exist. In those cases the pane says that it can't measure, and the command is still held, so you keep the choice between Proceed and Cancel even without a list of what would change.